**The completion notification and its limits**

The completion notification is the signal a session receives when a background eval runner exits during `/claude-api hillclimb`, the loop for improving a Claude-powered app. It reports an exit and should not be trusted until two things are confirmed on disk in the round's `vN/` directory. First, `vN/results.jsonl` should contain N×R rows, for N cases at R repetitions each. Second, `vN/summary.json` should be present. A short row count calls for re-launching the same command.